When a company's staff work in claude.ai and produce chats, projects, and files, those items sit in one organization along with the members themselves. An administrator uses claude.ai/admin-settings, the Organization settings area, for both first-time setup and ongoing management. An organization of this type, intended for Claude apps such as claude.ai, is a Claude Enterprise organization.